**Worked example: a private, PE-backed target in the S&P Global IB/M&A tear sheet**

Suppose a banker asks for a profile of a privately held company owned by a private equity (PE) sponsor. The request is handled by the tear-sheet skill in S&P Global's plugin (GitHub repository anthropics/financial-services), under its Investment Banking / M&A reference.

Planning starts from the company's status. For private companies the core is the header, business overview, financials and relationships, and other parts are allowed to be sparse.

Relationships therefore carry much of the sheet. S&P Capital IQ relationship data is grouped under Customers (the top 3-5 named clients), Suppliers (key vendors and technology providers), Partners (strategic alliances, distribution, JVs) and Competitors. A name alone would not be useful, so each entry carries its type and a parenthetical description, in the manner of "AWS — cloud infrastructure (primary hosting provider)". The reference rates this block as strategically valuable and notes that most competing tear sheets do not have it.

Next comes ownership. If the tools return it, the Ownership Snapshot names the sponsor, the year of acquisition and the stake held. The reference's reasoning is that ownership bears directly on deal complexity: a PE-backed firm needs a fundamentally different deal approach from a founder-controlled company or a widely held public one.

Before rendering, Claude is instructed to estimate the page count. Assume the relationship list is long and, combined with M&A Activity, would run past one full page. That triggers the skill's cut order, which begins by removing the Ownership Snapshot. Four parts are protected however far the cuts go: Business Overview, Revenue & Segment Breakdown, the core Financial Summary, and the company's own transactions.